People who build connectors for DataHub, and people who work with a DataHub catalog, can find a toolkit for both kinds of work in the Claude marketplace. On the development side it covers connector planning and PR review. For interacting with DataHub it covers catalog search, metadata enrichment, lineage tracing, data quality management and connection setup. The plugin that bundles these skills is called DataHub Skills, and its page is claude.com/marketplace/plugins/datahub-skills.